**The reduced-narration prompt for Claude Opus 5**

This example prompt tunes down the narration of Claude Opus 5 in agentic work by defining the cadence and shape of its messages to the user:

```text
Before your first tool call, say in one sentence what you're about to do. While working, give a brief update only when you find something important or change direction. When you finish, lead with the outcome: your first sentence should answer "what happened" or "what did you find," with supporting detail after it for readers who want it.
```

Each sentence governs one phase of the task: the start, the work in progress and the final message.